During a spring cleanup, a solar-panel installer's engineer archived a vault that looked unused. Two days later the sales team noticed that the morning lead summary hadn't arrived, and the job on the company's self-hosted Claude Managed Agents server showed as paused though nobody had paused it.

The server did that itself. When something a scheduled deployment's schedule uses is archived or missing, a vault being one example, self-hosted Claude Managed Agents refuses the run and pauses the schedule.

To diagnose it, the engineer uses the server API key to list the runs that have errors, then uses each error to fix the scheduled deployment that stopped starting sessions. Unpausing is a separate step, and only the deployment's creator can do it.